**Why a Claude task stopped partway in Docs, Sheets, or Slides**

A task that ends before it is finished can have two causes in Google's editors. Google halts any single long operation once it has run for up to six minutes, which is why very large jobs should be requested in stages. Closing the sidebar also ends whatever Claude is doing at that moment, so leave it open until the work is done. Both limits apply to the beta of Claude for Google Workspace.